# Tracing `prev_id` through three turns

One variable connects the turns when cache diagnostics, the Claude API feature that reports where consecutive prompts diverged, runs in a loop. This Python SDK example uses `claude-opus-5-6`:

```python
import anthropic

client = anthropic.Anthropic()
SYSTEM = "You answer questions about a product manual. <document>...</document>"

messages = []
prev_id = None

for question in ["How do I install it?", "How do I reset it?", "How do I store it?"]:
    messages.append({"role": "user", "content": question})

    response = client.beta.messages.create(
        model="claude-opus-5-6",
        max_tokens=1024,
        cache_control={"type": "ephemeral"},
        system=SYSTEM,
        messages=messages,
        diagnostics={"previous_message_id": prev_id},
    )

    d = response.diagnostics
    if d is not None and d.cache_miss_reason is not None:
        print(d.cache_miss_reason.type)

    messages.append({"role": "assistant", "content": response.content})
    prev_id = response.id
```

| Turn | `previous_message_id` sent | Compared with |
| --- | --- | --- |
| 1 | `None` (JSON `null`) | Nothing |
| 2 | `id` of response 1 | Request 1 |
| 3 | `id` of response 2 | Request 2 |

Each pass adds the user message, calls the API, prints a reason when one exists, and finally records the assistant content and the new `id`. Turn 1 opts in by sending the object with a null ID, and its response always has `diagnostics` set to `null`, since no earlier request exists.

A turn that prints nothing has more than one possible explanation. `d` is `None` when nothing diverged before the last breakpoint (the last `cache_control` point), but it is equally `None` when `previous_message_id` was null or the request omitted the `diagnostics` object. The second guard catches `{"cache_miss_reason": null}`, which means that the comparison had not finished when the response was serialized. That can happen when a response starts very quickly, and the result is inconclusive, so the next turn is the one to check.